`defer_loading` on a client toolset (`computer_toolset_20260801` or `browser_toolset_20260801`, Claude Messages API) is set for each member inside `configs` and never on the entry. All enabled members need the same value, because under tool search the toolset loads and expands as one definition. Entry-level `defer_loading` or mismatched values produce an `invalid_request_error`. If every enabled member defers, declare a tool search tool that isn't itself deferred in the same request, as nothing else can surface the toolset.